**How to brief a new member joining a Claude Team or Enterprise plan**

An administrator welcoming colleagues to Claude for Work (Anthropic's Team and Enterprise plans for organizations) can cover the essentials of account control in five steps.

1. **Name the Primary Owner.** Tell members who the organization has designated for this role. The Primary Owner manages every member's Work account and all associated data, so members need to know whom to approach.

2. **Point to the setup information.** Remind members that details about data access and control are shared with them when their Claude for Work plan account is set up, and suggest that they read those details.

3. **Explain which features are available.** The organization determines the Claude services and features that members can access, and it may decide to restrict some functionality. Listing any limits early helps members understand why a feature might be absent from their Work account.

4. **Share internal policies, if any exist.** An organization may have its own rules for using the Claude for Work plan. Members are directed to the Primary Owner for guidance on such rules, so the Primary Owner should be ready to explain them.

5. **Say where contract questions go.** A member's use of the Work account is governed by the agreement between Anthropic and the organization. Anyone who wants the details of that agreement should contact the Primary Owner.

These steps apply equally to a Team plan and to an Enterprise plan.